While adapting a skill from the Claude for Manufacturing plugin, an automation engineer runs the lookup script from inside the plugin's directory and it refuses to work. The refusal is intended. The plugin, an unmaintained reference implementation in anthropics/claude-plugins-official, says in `shared/replies.md` that every skill reading the plant profile or a rate must first run this command from the task's own folder, never from inside the plugin's folder:

```
python3 -I <this skill's folder>/../../shared/scripts/plant_setup.py find
```

The skill then carries out the `setup_page_first` step of `find` before anything else. That step lists the user's artifacts, looks for the private pages that hold the plant's memory, and brings them into the task. Only afterwards does the skill read the profile at `profile_path` and any rate at `rates_path`. The engineer's fix is to run the command from the task's folder.